**Partner driver or homemade driver: either way it comes from outside the SDK**

An early decision for a web or desktop agent is where its driver comes from, meaning the code that actually operates the browser or desktop. A partner integration can provide it, or the developer can implement one. The browser or desktop itself must be supplied too, along with any URL policy for vetting `navigate` calls. None of these pieces is included with the beta browser and computer toolsets in Claude's Python and TypeScript SDKs.